**Exercise: predict the transcript**

*Setup.* A developer in a Claude Enterprise organization runs Claude Code on a laptop. The session is a local session (one on the user's machine) that the Claude Compliance API covers. During it:

1. A system prompt is in place, and an MCP server supplies tools.
2. The developer types a question and pastes a screenshot of a failing build.
3. A thinking block is produced.
4. A tool is called and returns a result.
5. The assistant's response arrives with citations attached to its text.

State what the transcript shows for each step.

*Solution.*

1. A marker message takes the place of the system prompt. The tool definitions and the MCP server configuration are absent, as they would also be from a remote transcript.
2. The typed question is present. The screenshot is binary content, so it is omitted, and a placeholder `text` block marks where it was.
3. Nothing appears. Transcripts are limited to user prompts, assistant responses, and tool activity.
4. The tool activity is present.
5. The response is present, but its `text` blocks carry no citation metadata in a local transcript.

*Follow-up.* What changes if the developer had used a Claude Console Developer API key, or had run Claude Code through a cloud platform? The Compliance API would not include the usage at all. Had the work run as a Claude Code cloud session, on cloud infrastructure instead of the laptop, the remote session endpoints would return it only if the session belonged to a project in the new projects experience.